Three separate tools at a grocery wholesaler touch employees' Claude budgets: a wall display that refreshes spend, a bot that polls for new asks, and a script that adjusts caps. Each one is throttled modestly on its own, yet all three see intermittent rejections.

They are drawing on one allowance. All eight endpoints of the Spend Limits API, which serves Claude Enterprise organizations, share a single per-organization limit of 60 requests per minute. Requests over the limit return 429 Too Many Requests.

The four spend limit endpoints and the four increase request endpoints count together, reads and writes alike, so the tools must keep their combined rate within 60 per minute. The display can cut its share by paging through `GET /v1/organizations/spend_limits/effective`, which returns one row per current member, and by refreshing less often. Each tool should slow down when it receives a 429.